**Sending a finished report out by email or to Drive**

Lucía, a market analyst, builds a spreadsheet with Claude's help and then leaves the app to attach it to an email and drop a copy in Google Drive. Her company runs Claude Desktop on third-party inference with Google's Gmail and Drive MCP servers, and she asks IT whether Claude could do the sending.

It can in Claude Desktop 20.10192.0 or later. Once the administrator sets `mcpFileUploadsEnabled` to `true`, Claude can attach files to emails and drafts in Gmail and upload files to Google Drive.

The administrator should know the setting's reach before changing it. Turning on `mcpFileUploadsEnabled` is not limited to Gmail and Drive: it also lets Claude send files to the organization's other managed servers, the ones the administrator configures for users. Size limits and approvals apply to exchanging files with managed servers.